The treasurer of an amateur astronomy club approves $20 for an agent that writes a stargazing guide every evening. The club's volunteer developer types that limit into the recurring job and assumes everything will stop once the $20 is used up.

It won't. In Claude Managed Agents (beta), a scheduled deployment starts a new agent session at each cron trigger, and it copies its optional `budget` onto every one of those sessions. The cap bounds each run separately and is not a cumulative ceiling across runs.

```json
{"type": "limit", "max_list_cost": {"amount": "2000", "currency": "USD"}}
```

The amount is in cents, so `"2000"` lets every single run spend up to about $20 USD. Seven evening runs could together reach about $140. The developer should choose the amount by asking what one guide may cost. A cap of `"500"`, for example, is $5 per run.